`scheduled-send.html` is the full example plan included with the html-plan community plugin. The plugin's README points to it at this path:

```
skills/html-plan/examples/scheduled-send.html
```

It is an HTML file, matching the plugin's output format of one HTML page per plan. The html-plan plugin is listed in the anthropics/claude-plugins-community repository on GitHub.